**Unreadable or linked `keymap.json` in Zed**

Two properties of the Zed keymap file can stop Claude Code from editing it during `/terminal-setup`. If the file can't be read, with file permissions as one possible reason, the first line of the reply is `Couldn't read your Zed keymap, so it was left unchanged.` If `keymap.json` points to another file as a link, the first line is `Your Zed keymap is a symbolic link, so it was left unchanged.` Either way the file stays as it was, and the reply supplies the binding for manual entry.